**Thinking titles and browser use: same rating, different enforcement**

Thinking titles and the browser use tool are both rated "No" for HIPAA in the Claude Messages API, but the API responds to them differently. For thinking titles, a HIPAA-enabled organization that sends the beta header `thinking-display-titles-2026-12-01` receives a 400 error. For browser use, a request that includes the `browser` toolset goes through unblocked, although HIPAA readiness doesn't cover the tool. Keeping protected health information away from the browser use tool is therefore the organization's job.